A first-year graduate student has been handed a new project and a long reading list. He has to square the published papers with public database entries and with what his lab found earlier, and he worries about citing a paper for something it never said.

In Anthropic's Claude Science product guide, this early-stage work is called "Discover and plan." The guide describes it as reading, reconciling and designing across literature, public databases and the lab's prior results, and it says Claude Science compresses that cycle.

For the reading itself, Claude Science performs literature review and synthesis across primary sources. The student's worry about references has a specific answer: the review comes with citation verification, which is carried out by Claude Science's background reviewer.